`CLAUDE_CODE_DISABLE_AUTH_REFRESH_LOCK`, set to `1`, turns off the way Claude Code processes share an `awsAuthRefresh` run. `awsAuthRefresh` is the command that renews Amazon Bedrock credentials after they fail a check against STS. Normally, when that check fails at the same time in several processes that use the same command and credentials, such as separate terminals or IDE windows, one process runs the command and the rest wait for it. A process that has waited 60 seconds with a request pending runs the command itself.